A SQL query can be checked for efficiency and security issues, a drafted customer email can be assessed for tone and policy compliance, and API documentation can be checked for completeness, clarity and accuracy against the codebase. In each case one agent writes and a second agent performs the check, with the writer refining on the feedback. Anthropic offers these three as examples of the evaluator-optimizer workflow in its March 5, 2026 article on common workflow patterns for AI agents.